**Why do I get a 403 whenever I add `mcp_servers`?**

I've been going over my request to the beta Claude Messages API for an hour. With `mcp_servers` included, it returns HTTP 403 and the code `organization_mcp_servers_disabled`. Did I configure the server wrong?

**Answer:** The cause is an organization setting. The code `organization_mcp_servers_disabled` means that an admin of your organization has turned off MCP (Model Context Protocol) servers in the Console, so the request cannot use `mcp_servers`. Editing the server entry doesn't address that, because the restriction comes from the admin's choice in the Console.

A different code covers a rejected server name: `mcp_server_name_invalid`, with HTTP status 400. Both codes are reported in `error.details.error_code` of the response body.